**Privilege analysis in `subpoena-triage`**

The `subpoena-triage` skill in Anthropic's litigation-legal plugin (claude-for-legal repository) asks whether attorney-client privilege or work product is likely implicated. Its stated expectation is almost always yes for anything legal-related, and often yes for communications involving in-house or outside counsel. The skill also checks other privileges: trade secret, HIPAA if applicable, state privilege and common interest. It flags that a privilege log will be required, in the format set in `~/.claude/plugins/config/claude-for-legal/litigation-legal/CLAUDE.md`. The skill calls this a first-pass read, with the final call left to counsel.